A solo developer runs a flashcard generator on the Claude API and watches every dollar. He wants the cards to arrive sooner but has put off investigating, fearing a surprise bill.

Most of what `/claude-api latency-optimize` does costs no API money. Reading the code and logs, profiling where the time goes, listing options and drafting diffs are all unbilled. The paid part is timing: measuring a change means running real Claude API requests, and those are charged.

The workflow keeps the two apart. Run as a bare subcommand, it finishes the unbilled reading and profiling, describes the changes that fit, and ends with one plain sentence saying that timing them spends real API money, giving the expected cost and asking for approval. Nothing billed runs until he says yes, so he can see the findings and the price before deciding.